A dashboard dropdown should list each distinct value of a data field once, after an entry that selects everything. Anthropic's build-dashboard skill (data plugin, anthropics/knowledge-work-plugins) writes only the first entry by hand, as `<option value="all">`, in a `<select>` that sits in a `filter-group` div and has `onchange="dashboard.applyFilters()"`. The remaining entries come from the data, deduplicated and sorted with this line:

```javascript
const values = [...new Set(data.map(d => d[field]))].sort();
```

Each value is appended as its own option while the "All" option stays. The helper responsible is `populateFilter(selectId, data, field)`.